Employers paste free-form vacancy text into a job board, which has to fill four database columns: title, city, salary range and contract type. Asked for those details, Claude returns a paragraph that contains them, and the import script has nowhere to put a paragraph.

The board needs a structured, guaranteed-shape output, meaning a JSON object with specific fields instead of prose that happens to hold the information. Tool use on the Claude API provides that, because a tool schema enforces the shape.

The developer defines a tool for saving a listing, with the four fields in its schema, and includes it in the request's `tools` array. When Claude calls it, the response contains a `tool_use` block with the tool name and a JSON object of arguments. The import script takes the four values from those arguments and writes the row.